**Q: Is running `prompt-audit` guaranteed to leave me with a shorter prompt? I'd like to log it as a speedup without benchmarking.**

No, so benchmark it. The `prompt-audit` subcommand of the `claude-api` skill is meant for instructions, skills and tool descriptions that were written for older Claude models. It is a reasonable step when trimming input, but it does not only remove text: where a tool is under-described, it can make the description longer.

On the Claude API every uncached input token adds to time to first token, so a diff with added text may not shorten the wait. Time the diff the same way as any other latency change and run it through your eval. Its edits touch `system` or `tools`, so apply them between conversations.